A supervisor who sees a single count has no way to know that two systems gave different ones. That is why skills in the claude-for-manufacturing plugin are not to pick a winner when the joined view and the raw rows differ on a count. Both figures go into the report, each labeled, and the plant decides which system is correct. The mismatch is treated as a finding about the export. This instruction comes from the consolidated dataset contract, which relies on `absent-is-not-zero.md` in naming silent resolution as the failure mode.